**Q: I assumed the campaign check in the PaidSync plugin is just for Google Ads campaigns that have stopped serving. True?**

That's too narrow on both counts. The `campaign-check` skill in the PaidSync plugin for Claude applies on any platform, and it covers more than stalled delivery. PaidSync lists it for a campaign that is not spending or has 0 impressions, for an ad that was disapproved, for a suspended account, and for a failed payment. You can also use it before anything has gone wrong, because checking a campaign before launch is one of its stated uses.